A patch coordinator at a manufacturer has a busy afternoon ahead. He needs to copy an existing update rule for a second plant, see whether a scheduled time slot is currently open, and accept or turn down a pending update. He asks a colleague whether Claude has the means to do these in Automox.

The official Automox MCP server gives Claude tools in this area, and its Claude marketplace listing names them. Among the policy and patch tools are:

```
apply_policy_changes
clone_policy
delete_policy
create_policy_window
check_window_active
assign_policies_to_saved_search
decide_patch_approval
apply_remediation_actions
```

By name, clone_policy, check_window_active and decide_patch_approval line up with his three jobs. The server connects Claude to his Automox environment, so he makes these requests in natural language. The eight tools are a small part of the server's 133 MCP tools.